**Claude Agent SDK**

The Claude Agent SDK is a standalone package, available for TypeScript and Python, that embeds Claude Code's autonomous agent loop in a developer's own application. In that loop, Claude evaluates a prompt, calls tools, receives the results and repeats until the task is complete. The package gives the application programmatic control over four things: the tools, the permissions, the cost limits and the output.